**Design note: a stateless MCP server acts only on what the client stated**

Two rules in SEP-2575 ("Make MCP Stateless", Final, created 2025-06-18) bind a Model Context Protocol (MCP) server to the client's explicit declarations. One covers capabilities and the other notifications. The proposal stands as a record of the accepted design; the current specification is authoritative.

*Capabilities.* Clients declare optional features on every request in `clientCapabilities`, and a server MUST NOT lean on any that are absent. Where a request cannot be processed without an undeclared capability, the server MUST answer with a JSON-RPC error specifying the missing ones. The type is `MissingRequiredClientCapabilityError`, and its code is `-32021`, exported as `MISSING_REQUIRED_CLIENT_CAPABILITY`. In `error.data.requiredCapabilities`, a `ClientCapabilities` value, the client finds what the server requires for that request. On HTTP the response status is `400 Bad Request`.

*Notifications.* The `subscriptions/listen` RPC opens a long-lived notification channel, and nothing on it is on by default. The request's `notifications` param has this shape:

```ts
notifications: {
  toolsListChanged?: boolean;      // notifications/tools/list_changed
  promptsListChanged?: boolean;    // notifications/prompts/list_changed
  resourcesListChanged?: boolean;  // notifications/resources/list_changed
  resourceSubscriptions?: string[]; // resource URIs
};
```

The client MUST opt in to each type that it wants. Omitting a field and setting it to `false` mean the same thing: the server MUST NOT send that type.

*Difference in outcome.* An undeclared capability that the request needs produces error `-32021`. An unrequested notification type is simply withheld, even when the server's tools, prompts or resources have changed.